Teaching with AI and studying with AI get separate courses in Claude Academy, and both rest on the 4D framework of Delegation, Description, Discernment and Diligence. Students aiming at learning, career planning and academic success through responsible AI collaboration take the 3-hour "AI Fluency for students" (5 lessons, 1 quiz). Faculty, instructional designers and education leaders working on course design, learning materials or teaching practice take the 1.5-hour "AI Fluency for educators" (4 lessons, 1 quiz).